Developers who want to understand how cost, latency, and quality trade off against one another when working with thinking budgets and effort levels can find those topics covered in a session at Anthropic's Code w/ Claude 2026 event. A recording is available to watch from the session's page on claude.com. The session is titled "The thinking lever."